Kenji's export of Claude usage at a 2,500-person insurer always stops at exactly 100 employees, and he has been assuming the rest never log in.

He is seeing only the first page. List User Activity, `GET /v1/organizations/analytics/users` in the Claude API's beta organization analytics API, returns 100 results per page by default. The `limit` parameter accepts any value from 1 to 1000. To continue, Kenji takes the `next_page` field from a response and sends it back as `page`; the cursor is opaque, so he passes it along unchanged.

```http
GET /v1/organizations/analytics/users?date=2026-02-24&limit=1000
GET /v1/organizations/analytics/users?date=2026-02-24&limit=1000&page={next_page}
```

The same loop works if he later adds `group_by[]=rbac_group_id`, since grouped responses paginate just like ungrouped ones. Calls require a Claude Enterprise plan and a key with the `read:analytics` scope.